**Smallest and largest view sizes in a Zoom Meeting SDK layout**

A minimum of 240 × 135 applies to both Speaker view and Ribbon view, while Gallery view needs at least 720 × 411. The maximums differ for all three: 1440 × 810 for Speaker, 1440 × 720 for Gallery and 316 × 720 for Ribbon. Speaker and Gallery are listed with a 16:9 aspect ratio, and Ribbon's ratio is variable. These figures are the Zoom Meeting SDK Component View constraints in the HD Video Resolution guide of the partner-built Zoom plugin, in Anthropic's knowledge-work-plugins repository.